Lena, a recruiter, heard from a colleague that the offer cards Claude shows her in Slack threads can be paused from a three-dot menu. She looks at the card in front of her, labeled "From Claude, only you can see this", and finds no such menu.

The card is a Claude Tag private suggestion, visible to one person in the channel. A suggestion posted in a channel that has no Configure page has no **⋯** menu, so the mute can't be started from there.

Lena can start it elsewhere. On a suggestion in a channel that does have a Configure page, she opens the **⋯** menu and selects **Mute for a week**. That mutes suggestions for her for 7 days in every channel of her organization, and it covers the channel without a Configure page too. Other people keep getting their own suggestions.